# Worked Example: From a Figma File to a Governed App on Vercel

Consider a hypothetical team that has a Figma design for an internal tool and wants a working app. Here is how the products in Vercel's Claude Marketplace listing would map onto that project.

**Generating the app.** The team starts with v0, the Vercel product that produces a working Next.js web app from a prompt, a screenshot, or a Figma file. This team supplies its Figma file, though either of the other two inputs would also be accepted.

**Continuing the build.** After the first version exists, the team can keep working in v0 or continue with Claude. Suppose it chooses Claude.

**Adding a model feature.** The team wants the tool to call a language model. Vercel AI Gateway, as the listing describes it, supplies one API key covering hundreds of models, including Fable, Opus, and Sonnet, with automatic failover and no extra fees.

**Gating access.** The listing names two products for governing and securing apps created with Claude. The first, Vercel Passport, would automatically put the tool behind the team's identity provider (IdP), as Vercel says it does for every app.

**Scoping permissions.** The second, Vercel Connect, would mint short-lived, scoped tokens for the tool. Those tokens map back to the permissions of the person using it, which the listing says means a user never accesses systems and data they shouldn't.